An accounting software team is building an agent that reconciles a year of ledgers, calling tools and handing parts of the job to subagents (helper agents that it spawns). They chose `xhigh` effort on Claude Opus 4.8 but copied the small response length limit from their old chat feature.

That limit needs to grow. Effort controls how much intelligence the model applies in exchange for token spend, and at `max` or `xhigh`, Claude Opus 4.8 needs a large max output token budget. The budget gives the model room to think and act across its subagents and tool calls. The recommended starting point is 64k tokens, tuned from there. The team can set the max output budget to 64k, run real reconciliations, and adjust the figure up or down according to what those runs require.